An Estonian monthly VAT return in the Arfiti ERP, whether as XSD-validated XML with the KMD INF annex or as a KMD2 CSV, falls within the scope of one plugin in the Claude marketplace. That plugin's listing names two further items alongside the return, the EC Sales List and a pre-close validation gate. The plugin is Arfiti Estonia, the ERP's country pack for Estonia.